**String, number or boolean: the value for a form field**

Setting a form element through the Claude API's beta browser toolset accepts three kinds of value: a string, a number or a boolean. This union is typed `BetaBrowserFormInputValue` and goes in the `value` field. The element itself is identified in `target` by an element reference of type `BetaBrowserRefTarget`, and a `tab_id` may be added if wanted. Those fields make up the input of the `form_input` action.

```json
{
  "target": { "type": "ref", "ref": "ref_7" },
  "value": 3
}
```